**Changelogs don't need the security team's model**

Inside a verified cybersecurity company, the release-notes generator was pointed at Claude Mythos 5 simply because that ID was already in the shared config. It reads months of commit history and costs more than the job seems to deserve.

Claude Opus 5.6 and Claude Sonnet 5.6 keep the same 1M-token context, 128K max output and always-on adaptive thinking, in which the model decides how much to think.

| Model | Input / output per million tokens | Default effort | Reliable knowledge cutoff |
| :-- | :-- | :-- | :-- |
| Claude Mythos 5 | $10 / $50 | `high` | Jan 2026 |
| Claude Opus 5.6 | $4 / $20 | `medium` | Oct 2026 |
| Claude Sonnet 5.6 | $2 / $10 | `medium` | Oct 2026 |

One default shifts on switching. A request that omits the effort parameter on the Claude API moves from `high` to `medium`, so the generator's output deserves a fresh look.